Midway through a chat of simple questions, a user of a Claude API app might paste in one tricky bug. The developer wants more reasoning for that one turn alone. The reverse also happens: a single routine question lands in a demanding conversation and needs little reasoning before the answer. For either kind of one-off turn, the developer can steer Claude's thinking from the prompt.